To add or remove tools partway through a Claude API conversation and keep the prompt cache, a developer uses a beta that Anthropic announced on July 24, 2026 for Claude Fable 5, Claude Mythos 5, Claude Opus 5, and Claude Opus 4.8. Using it means sending a header with the requests, and its name ends in the date 2026-07-01:

```
mid-conversation-tool-changes-2026-07-01
```